Home brewers get step-by-step brew-day schedules from an app whose Rust server streams them from Claude. Occasionally a schedule breaks off somewhere around the boil. The developer has been searching the error's printed text for keywords to guess whether the API itself reported a problem.

The Claude API Rust SDK has a named variant for this case. An API error that occurs in the middle of a stream is `anthropic::StreamError::Event`, and it offers a `kind()` method. The server can check for that variant in place of matching strings, then call `kind()` and log the result or use it to choose what to tell the brewer.

Recognizing the error doesn't resume anything. The SDK makes no retry once a stream opened with `client.messages().create_stream(params)` has started, so getting the rest of the schedule depends on the application deciding to send another request.